**Issuing the dispatcher a new certificate**

Before 825 days have passed, the dispatcher of a self-hosted Claude Managed Agents cluster on Kubernetes needs a new certificate. Renewal reuses commands from the original install: one `openssl` command, plus the two `kubectl` commands that come directly after it. A restart comes last, with `kubectl -n cma rollout restart deployment/cma-dispatcher`. The three commands to repeat are in the install step named "Create the sandboxes' namespace and certificate."